`/ship` and `/steward` are two Claude Code commands for getting a pull request ready to merge. `/ship` is for a change that you have finished, and it includes a review by Claude. `/steward` is for a pull request that is already open, and it skips that review. Each command runs in your own session, which means its work counts toward your plan's usage or your API billing.